Lines with 3 or fewer characters after normalization are left out when the Claude Code analytics dashboard adds up the code that Claude Code helped write in merged pull requests. The longer lines that remain are called "effective lines", and their total across all merged PRs appears as "LOC with Claude Code". Organizations on Claude for Teams or Claude for Enterprise see this number through contribution metrics, which are in public beta.